`curl` gives no useful answer when pointed at a Claude Enterprise MCP tunnel, the link that exposes a private Model Context Protocol (MCP) server to claude.ai as a custom connector. Each tunnel has a domain such as `abc123.tunnel.anthropic.com`, and Claude is the sole caller that can send requests to it. A web browser is shut out for the same reason. To confirm that the tunnel works, have an Owner add the connector under **Organization settings > Connectors** and run the test from Claude.